Adspirer, also called Adspirer Ads Agent, is a plugin listed in the Claude marketplace for cross-platform ad management. It works with four advertising platforms: Google Ads, Meta Ads, TikTok Ads and LinkedIn Ads. A person using the plugin manages campaigns on those platforms through natural language, describing the task in ordinary sentences and letting the plugin's tools handle it.